**Where Zoom Contact Center keeps its historical datasets and logs**

Eight historical dataset endpoints, two historical log endpoints and a single operation logs endpoint add up to 11 operations in the Zoom Contact Center API. None of them uses POST, PATCH or DELETE; all are GET requests. The endpoint inventory of the partner-built Zoom plugin for Claude, found in the GitHub repository anthropics/knowledge-work-plugins, files these 11 operations together under the tag named "Reports V2(CX Analytics)", separately from the tag "Reports(Legacy Reports)".